Inspect the JSON that your own client library sends if backup models seem to lose the request's effort, task budget, `speed` or `thinking`. An entry written out like this wipes those settings for its attempt:

```json
"thinking": null,
"speed": null,
"output_config": null
```

A library that emits every unset field as `null` does this to all entries without your asking. The SDK omits fields you didn't set and so avoids the problem. The behavior belongs to `fallbacks` on the Claude API under the server-side fallback beta `server-side-fallback-2026-07-01`.